**Q: Zoom has several official Zoom Apps sample repos. A teammate told me zoomapps-sample-js is the one to learn from. True?**

Your teammate's pick matches the migration guide in the zoom-apps-sdk skill of the Zoom plugin (in anthropics/knowledge-work-plugins). The guide lists five official sample repositories with the version of the Zoom Apps SDK, `@zoom/appssdk`, that each one uses. It shows zoomapps-sample-js on ^0.16.26, gives it the status "Current" and calls it the "Best reference". That range matches the version the guide recommends, v0.16.26 or later. It is the only one of the five marked current: the guide rates three of the others as outdated and one as slightly outdated.